**A runbook step that doesn't fit every client**

Andre is a consultant who rolls out Claude Desktop on third-party (3P). His runbook says that a machine's first Claude Code policy file gets `"parentSettingsBehavior": "merge"`, so that Claude Code keeps the managed policy values Claude Desktop supplies. Two new clients are set up differently, and he wonders whether the step carries over unchanged.

It doesn't. `parentSettingsBehavior` affects how Claude Code managed settings (the administrator policy for Claude Code) combine with the Claude Desktop policy, and where it is set differs for two kinds of Code session:

- sessions that get server-managed settings, when the Claude API is the provider
- sessions that get `code` settings from a Claude apps gateway

By default, these sessions also ignore most keys in the device's managed settings. Andre identifies each client's case and follows the placement instructions for that case.